Warp's self-improving agent architecture has two skills with human feedback in between. Skills are file-based encodings of knowledge that keep instructions out of the raw prompt. One is the inner, or base, skill and the other is the outer, or improver, skill. The inner skill holds the functional domain knowledge and instructions. For example, when a pull request (PR) is opened, Warp's code agent executes using the base skill and context to produce its review.